A developer built an internal dashboard that shows his company's starting model for Claude. Today the tile is blank and his parser throws an error on an empty value, which he takes for a failed request.

The empty value is meaningful. In the Compliance API response from GET `/v1/compliance/organizations/{organization_id}/settings`, the `default_model` setting describes the model and effort level that new conversations start with, and two of its fields can be null:

```json
{
  "name": "default_model",
  "type": "default_model",
  "value": {
    "api_name": null,
    "effort_level": null,
    "effort_level_enforced": false,
    "enforced": false
  }
}
```

`api_name` is the default model, or null when the organization uses the model Anthropic recommends. `effort_level` is `low`, `medium`, `high`, `xhigh` or `max`, or null when the model's own default applies. His dashboard should label those cases, and should separately handle the setting being omitted, which happens when there is no single organization-wide default or it is not a publicly available model.